**Which headers does the Claude Compliance API expect when deleting a Code Artifact? I thought `x-api-key` was mandatory.**

For `DELETE /v1/compliance/apps/code/artifacts/{artifact_id}`, two headers are defined: `anthropic-version`, a string, and `x-api-key`, also a string but optional. So `x-api-key` isn't mandatory on this endpoint. A request can set `anthropic-version` and pass the compliance API key as a Bearer token in the `Authorization` header:

```bash
curl https://api.anthropic.com/v1/compliance/apps/code/artifacts/$ARTIFACT_ID \
    -X DELETE \
    -H 'anthropic-version: 2026-10-21' \
    -H "Authorization: Bearer $ANTHROPIC_COMPLIANCE_API_KEY"
```

Running this permanently deletes the Code Artifact and all its versions, with no way to undo it.